**Q: How many questions per turn does the corporate-legal setup interview allow, and how are multi-part questions counted?**

Each turn is limited to 2-3 answerable prompts, and subparts count individually. The cold-start-interview skill in Anthropic's corporate-legal plugin states that one question with 5 subparts is 5 questions, so bundling several asks under one heading does not get around the limit. The skill gives Claude a practical test: can the user answer without scrolling? If the questions do not fit on one screen, there are too many. It also prefers structured tap-through questions where possible, because they require neither scrolling nor typing.